**GitHub and Notion connectors for design docs in Claude Cowork**

The GitHub connector lets Claude read the relevant code and past architecture decision records (ADRs) while it writes a design doc in Claude Cowork, so the proposal references the system as it actually is. The Notion connector is optional in this workflow. With it, Claude can pull the team's RFC template, the outline for a design proposal, and publish the draft into a design-review database.